Standardized third-party capabilities reach an agent in the Claude Managed Agents beta from MCP servers. These servers are listed in a field of their own, written `MCPServers` in Go, `McpServers` in C#, `mcpServers` in Java and PHP, and `mcp_servers` otherwise. The tools that the agent may use are declared separately. Custom tools, MCP tools and pre-built agent tools can sit side by side in that list, which is the agent's `tools` field.